`DISABLE_TELEMETRY`, `DISABLE_ERROR_REPORTING` and `CLAUDE_CODE_DISABLE_NONESSENTIAL_TRAFFIC` are the switches that turn off usage metrics and error reports in Claude Code. All three are environment variables, not top-level settings keys. There are two places to set them: in the `env` key of a Claude Code settings file, or in the shell. The session survey can be turned off from a settings file with a key of its own, `feedbackSurveyRate`.